For every entry of a Claude message batch read in PHP, `$entry->result->type` holds one of four strings: `'succeeded'`, `'errored'`, `'canceled'` or `'expired'`. The value describes one request, not the batch as a whole. With the Claude PHP SDK, a tally of these values shows how the requests in a finished batch turned out.

```php
$counts = ['succeeded' => 0, 'errored' => 0, 'canceled' => 0, 'expired' => 0];

foreach ($client->messages->batches->resultsStream($batch->id) as $entry) {
    $counts[$entry->result->type]++;
}
```

Note the spelling `'canceled'`, with a single l.